# Decision guide: which beta method returns a stream, a page or an optional value (Anthropic Rust SDK)

Methods under `client.beta()` in the Anthropic Rust SDK often return a wrapper type when awaited. Four wrappers appear in the calls below: `EventStream<T>` for streamed events, `JsonlStream<T>` for batch results, `Page<T>` for lists and Rust's `Option<T>` for a value that may be absent.

**You want a message from the Messages API.** Pick `client.beta().messages().create(MessageCreateParams)` for one `BetaMessage`. Pick `create_stream(MessageCreateParams)` on the same resource for an `EventStream<BetaMessageStreamEvent>`. Either way the request is `POST /v1/messages`, so the method name, not the path, tells the two apart.

**You want the output of a message batch.** The method is `client.beta().messages().batches().results(BatchResultsParams)`. It calls `GET /v1/messages/batches/{message_batch_id}/results` and hands back `JsonlStream<BetaMessageBatchIndividualResponse>`, which is a different wrapper from the `EventStream` used for messages.

**You want the events of a Managed Agents session.** `client.beta().sessions().events()` offers two readers. For a paged list, `list(EventListParams)` calls `GET /v1/sessions/{session_id}/events` and returns `Page<BetaManagedAgentsSessionEvent>`. For a stream, `stream(EventStreamParams)` calls `GET /v1/sessions/{session_id}/events/stream` and returns `EventStream<BetaManagedAgentsStreamSessionEvents>`. Here the paths differ, and so do the inner types.

**You want to poll an environment for self-hosted work.** `client.beta().environments().work().poll(WorkPollParams)` calls `GET /v1/environments/{environment_id}/work/poll`. It is neither a stream nor a page: the result is `Option<BetaSelfHostedWork>`, and calling code has to cover `None` as well as `Some`.